**The JWT bearer grant type in self-hosted Claude Managed Agents**

RFC 7523's JWT bearer grant type is how a self-hosted Claude Managed Agents deployment submits a workload authorization grant, the JSON Web Token that it signs to obtain an access token. Two parameters travel with the JWT. `resource` identifies the MCP server, and `scope` carries the requested scope. A request can arrive without `scope`, and the authorization server then checks whether the agent can have that server's default scope.